Arjun, a financial controller, built a variance analysis playbook while working in his default Claude Cowork session. Now he has opened a project dedicated to next year's budget and assumes he will need to recreate the playbook there.

No rebuilding is required. The playbook is a skill, a reusable folder of files and resources that teaches Claude how to do a specific kind of work, and skills in Claude Cowork behave the same way in any conversation. That includes conversations inside a project.

His variance analysis skill shows up whenever variance analysis is the task. He can ask for it in the default Cowork session one day and inside the finance project the next, and the skill applies in both places.